**Q: We cloned the commerce-agents repo and like the demos. How do we get from there to an agent running on our own catalog and orders?**

You have two routes. Claude for commerce, Anthropic's open-source blueprint for shopping and merchant agents, bundles a Claude Code plugin that reads the cloned repository and builds an agent against your systems. The other route is manual: implement the shopping or merchant backend interface over your services, use the configuration flags to switch off systems you don't have, and set your brand name, assistant name, and voice. Whichever you pick, treat the blueprint as a reference implementation to fork and adapt. It is not a supported product or a hosted service.